"Won't all those extra calls cost more than just paying to store it longer?" a reviewer asks on a pull request for a screenplay-feedback tool. The tool runs on Claude Fable 5.1 and resends the script in the background while the writer revises.

Those calls are prompt cache keep-alives: `max_tokens: 0` requests on the unchanged prefix (the cached opening of the prompt) every 4 minutes, which stop the 5-minute cache from expiring. On Claude Fable 5.1 a cache read costs 0.025x the input price, $0.25 against $10 USD per million tokens at launch, while cache writes keep the standard multipliers. Re-reading the script is cheap, and the 1-hour cache's higher write price ($20 versus $12.50 USD) is the larger bill.

The reviewer is right in one measured case. With 45-minute pauses, Anthropic found the keep-alive requests cost more than the 1-hour premium. Read prices also differ by model.